At a telecom company with a very large workforce, an analyst asks Claude for year-to-date spend and waits well over a minute. On another attempt he gets raw data where he expected a chart. He is using analytics chat, the Enterprise plan feature in the analytics dashboard for plain-language usage questions. Some waiting is normal, since queries can take up to two minutes for large organizations. If a query repeatedly fails, by timing out or by showing raw data instead of a chart, he has two options. He can try a shorter date range, for example "for March" in place of "year to date." He can also contact support and include a screenshot of the result.